An empty or invalid value can arrive in a required parameter when Claude calls a developer's Python function in a Claude API application. The function should detect that case and raise an error. This habit is called validating inputs, and it is one of the best practices for tool functions, the plain Python functions that run when Claude needs extra information. It is particularly important because a clear error gives Claude a chance to try the call again with a proper value.